One dropped response left an accounting-memo drafter in an odd state. A bookkeeping firm approved paying for its Claude usage and the link exists, but the product saved nothing because the token call timed out after reaching the server.

In Linked billing, a Claude Platform OAuth beta feature, the code exchange with `auth.claude.com` returns the connection ID and the OAuth tokens, and it returns those tokens only once. With the response lost, recovery depends on the scopes that the app requested:

| Scopes requested | Recovery |
| --- | --- |
| `billing:attribution` alone | Send the firm to approve again with the same scope. The exchange returns the same connection ID and a new access token. |
| `billing:attribution` plus `offline_access` | Unlink the firm and have it link again. |

Simple re-approval fails in the second case: approving `billing:attribution offline_access` again returns `invalid_grant` and leaves the connection as it was.